A developer who just joined a team inherits a Terraform repository that refers to several stored credentials. He would like to see how each one authenticates and doesn't know where that information lives.

It lives under `auth`, a read-only attribute of the `anthropic_beta_vault_credential` data source in the Anthropic Terraform provider (public beta). The data source reads a credential stored in a vault, and `auth` holds the authentication configuration for that credential. It has three nested attributes:

- `environment_variable` carries a variable name, where in the outbound request the secret value is substituted, and on which outbound hosts.
- `mcp_oauth` carries an MCP server URL, the access token's expiry and the refresh token configuration.
- `static_bearer` carries an MCP server URL.

He reaches them with paths such as `data.anthropic_beta_vault_credential.inherited.auth.mcp_oauth`. Sensitive fields are never returned in responses.